**When some requests in a batch come back refused**

Suppose the results of a Claude API batch include several refusals among the answers. The developer picks out those refused entries, gathers the matching requests into a new batch, and directs that new batch to a different model. This use of a second batch for the refused subset is how Claude Platform developers retry refused batch requests.